# `InstructionsLoadedHookInput` in the TypeScript Agent SDK

`InstructionsLoadedHookInput` is the input for the `InstructionsLoaded` hook event in the TypeScript Agent SDK. Three data fields are required. `file_path` is a string, `memory_type` is `"User"`, `"Project"`, `"Local"` or `"Managed"`, and `load_reason` is `"session_start"`, `"nested_traversal"`, `"path_glob_match"`, `"include"` or `"compact"`. The optional fields are `globs`, an array of strings, plus the strings `trigger_file_path` and `parent_file_path`.

```typescript
type InstructionsLoadedHookInput = BaseHookInput & {
  hook_event_name: "InstructionsLoaded";
  file_path: string;
  memory_type: "User" | "Project" | "Local" | "Managed";
  load_reason:
    | "session_start"
    | "nested_traversal"
    | "path_glob_match"
    | "include"
    | "compact";
  globs?: string[];
  trigger_file_path?: string;
  parent_file_path?: string;
};
```